To find a feature in the Zoom Windows Meeting SDK, a developer begins at a service such as `IMeetingService`, descends to the object for that feature, and calls its methods there. The further down the path goes, the more specialized the operations become: bulk breakout room creation, for example, sits four levels deep. The Zoom plugin's singleton hierarchy guide, from a partner-built plugin in Anthropic's knowledge-work-plugins repository, closes on this idea with the line "The hierarchy is your navigation map."

```
IMeetingService → IMeetingBOController → IBOCreator → IBatchCreateBOHelper
```